**Three certificates are listed for our Claude Enterprise MCP tunnel and my team recognizes two. The third might be a leftover, or might not. What's the right order of steps?**

Bring in an Owner and follow the "Revoke an unused certificate" procedure together. Its first check rules out the leftover case, meaning an old certificate authority (CA) that one of your installs still serves.

If that check leaves the CA unexplained, revocation isn't the end of the work. You must also respond as for a compromised MCP tunnel, and this holds even if the Owner has already revoked the CA. An attacker with a connect token and their own trusted CA can impersonate your proxy and read requests, including OAuth tokens. Notify your Anthropic account team when you suspect a compromise.